**`dialogExpiry` and held messages from other Claude sessions**

`dialogExpiry` is the wait attached to the prompt for a message held from another Claude session. Claude Code 2.1.361 (January 6, 2027) improved that prompt: it shows as much of the message as fits, Ctrl+O shows more, and a key or click restarts the `dialogExpiry` wait. The release also changed how Claude handles many messages from other sessions, so that it finishes its current task and lets scheduled tasks start before answering them.